Reading the error code from a failed Claude API stream looks different in each SDK. The code belongs to the error event, the in-stream error sent after streaming starts, which can carry a code such as `enforced_spend_limit_reached`. The accessor by language:

| SDK | Accessor |
|---|---|
| Python | `error_code` |
| TypeScript | `errorCode` |
| C# | `ErrorCode` |
| Java | `errorCode().orElse(null)` |
| PHP | `getErrorCode()` |
| Go | `ErrorCode()` |
| Rust | `error_code()` |